A research assistant has a folder of discharge notes and pastes them all into one prompt to save time. The output looks tidy, but a spot check shows findings missing from the notes near the end, and nothing warned her.

The catalog in Anthropic's clinical-note-extract skill (anthropics/healthcare repository, file `failure-modes.md`) lists this as failure mode 1, batched-document recall collapse. Recall means the share of findings that actually get extracted. According to the catalog, when notes are concatenated into one prompt, recall on later notes drops sharply relative to processing each note alone. The miss is silent: there is no error, just absent findings.

The skill prevents it with Rule 1, one note per call. Its `extract-batch.js` step runs one worker per note, and each `note-extract-worker` subagent sees exactly one note in a clean context.